Jobs, users and projects each have their own listing tool in the connector that Tableau offers through the Claude marketplace. Jobs correspond to `list-jobs`, users to `list-users` and projects to `list-projects`. A separate tool named for getting an OAuth token, `get-oauth-token`, sits alongside them. The connector containing these four tools is the Tableau plugin for Claude.